Adaptive thinking is the thinking mode of Claude Mythos 5.2, and on this model it is always on. Under adaptive thinking the model decides how much to think, with the effort parameter steering that decision. On the Claude API, the default effort for Claude Mythos 5.2 is `high`. Adaptive thinking differs from extended thinking, which is the manual mode on earlier models that uses `budget_tokens`.